An e-commerce team has an agent rewrite product descriptions each evening. Midway through tonight's long run, a developer raises the recurring job's spending cap from $5 to $15, then sees that the run in progress is still held to $5.

The job is a scheduled deployment in Claude Managed Agents (beta header `managed-agents-2026-04-01`), which creates a new session at each cron firing. The deployment's `budget` is copied onto a session at the moment it fires. A later change to that budget applies from the next fired session onward, while sessions already running keep the cap they were created with. Moving `max_list_cost.amount` from `"500"` to `"1500"` (the value is a string in cents) on the deployment therefore affects tomorrow's run only. To change tonight's limit, the developer has to update the running session itself, through that session's own update.